A deployment bot run by platform administrator Kwame must lose its ability to restart services the moment a change freeze begins, even if the model has just asked for a restart.

`runner.remove_tools()` in the Anthropic Python SDK tool runner does this, on a runner created with `betas=["inline-tools-2026-09-15"]`. It takes the tools themselves or their names, and the tool stops being run straight away. A call that the model already made in the message being handled gets the same "not found" error result as a call to an unknown tool. Passing the tool to `add_tools()` again brings it back.

```py
for message in runner:
    if freeze_started():
        runner.remove_tools("restart_service")
    if freeze_ended():
        runner.add_tools(restart_service)
```

Server tools, which the API runs, are different: removing one only tells the model.